**Q: I'm a recruiter trying out Anthropic's HR Plugin. What does it have for tracking candidates and planning interviews?**

Two of its skills cover hiring. A skill here means domain knowledge that Claude applies automatically when it is relevant, with no slash command needed.

The `recruiting-pipeline` skill tracks and manages the recruiting pipeline across four stages: source, screen, interview and offer. The `interview-prep` skill creates structured interview plans, which include competency-based questions, scorecards and debrief templates.

Both skills in Anthropic's HR Plugin work without integrations. Connecting an ATS such as Greenhouse, Lever or Ashby brings in the candidate pipeline, interview schedules and offer tracking.